**Reporting usage under the right team's project**

Tomasz divides his week between a mobile app and a billing service, and he tracks his Claude Code usage for each in a spreadsheet. He already starts `claude` from a different launch script for each job and would like the script to decide where usage is reported.

`CLAUDE_CODE_ATTRIBUTION_PROJECT` does this in Claude Code v2.1.305 or later. It names the claude.ai Project that usage is reported under, given as the Project's UUID or ID, and it belongs in the launch environment:

```bash
export CLAUDE_CODE_ATTRIBUTION_PROJECT="<project UUID or ID>"
claude
```

The variable wins over the `/project` command, the `attributionProject` setting and the organization's default, so the value in each script decides. Claude Code sends it under the same conditions as the `attributionProject` setting.